Coloring her clusters by sample, a pharmacology PhD student finds that most of them are filled with cells from one sequencing run.

When one batch dominates clusters, the scvi-tools troubleshooting guide in Anthropic's Bio-Research plugin blames unbalanced batch sizes or incomplete integration. It starts by counting cells per batch with `value_counts()`. To balance them, it finds the size of the smallest batch, draws that many cells at random from every batch without replacement (`replace=False`), and joins the pieces with `sc.concat`. In the code, `np` is NumPy, `sc` is scanpy and `adata` is the dataset with a `batch` column.

```python
print(adata.obs['batch'].value_counts())

balanced = []
min_size = adata.obs['batch'].value_counts().min()
for batch in adata.obs['batch'].unique():
    batch_data = adata[adata.obs['batch'] == batch]
    balanced.append(batch_data[np.random.choice(len(batch_data), min_size, replace=False)])
adata_balanced = sc.concat(balanced)
```